# Code review: hook helpers in an upgrade to Claude Agent SDK for TypeScript 0.3.354

The pull request contains this file:

```ts
import type { SendFeedbackInput } from '@anthropic-ai/claude-agent-sdk';

// Called from the SubagentStop hook
function readStructuredResult(input: { last_assistant_message: string }) {
  return JSON.parse(input.last_assistant_message);
}
```

**Remove the import.** Version 0.3.347 deleted both `SendFeedbackInput` and `SendFeedbackOutput`, since the `SendFeedback` tool they described is gone.

**Move `readStructuredResult` to a different hook.** The function depends on something that lasted one release. Version 0.3.353 let `SubagentStop` hooks read structured output in `last_assistant_message` and block it, and 0.3.354 reverted both abilities. Use a `PreToolUse` hook on `StructuredOutput` instead.

**Account for refused deferrals.** If the project's `PreToolUse` hooks defer tool calls, note what 0.3.349 changed. A deferred call is refused when it arrives in a non-streamed response, as happens after a failed stream, and that response holds other calls too. Claude is told to retry the call alone, so tests should not assume that a deferral always goes through on the first attempt.

**An optional improvement.** The description of the pull request says that the prompt hook cannot see uploaded files. Version 0.3.348 added `attachments` to `UserPromptSubmitHookInput`. It holds the images and documents sent with the prompt and gives a file path for each image.